**Explaining role, jargon and output style to Cowork once**

A request such as "update the QBR deck" can leave Claude needing to ask what that term refers to. Claude Cowork users avoid the question by defining their acronyms and shorthand ahead of time in a brief that applies to all sessions. The same brief is the place for a description of the user's role and work, and for delivery preferences like preferred tone, length and format. All of this goes into global instructions, which are written once in Claude's Settings.